**The stock step in the C2 build**

The stock step is part of the path C2 build, where the rfq-to-quote skill of Claude for Manufacturing models a part from the customer's drawing. Material, form and size are taken as the drawing or its material spec states them. A fit check then compares the part envelope plus the cleanup allowance against the stock, and the source of that allowance is given. If the part fits only without cleanup, it is flagged.